A spreadsheet at a tutoring marketplace lists every Slack channel with the IDs that Slack assigned, and a developer intends to generate Terraform import blocks from that column. It is the wrong column.

For Claude Tag (Claude in Slack, a beta API for Claude Enterprise organizations only), `import` blocks in Anthropic's Terraform provider take Claude Tag's IDs. A channel's ID begins with `slch_` and is not Slack's own ID:

```hcl
import {
  to = anthropic_beta_claude_tag_slack_channel.incidents
  id = "slch_011CZkZmRt4vNq8sHbYw2KdX"
}
```

Here `to` is the resource address and `id` is the `slch_` value, which the developer has to find for each channel first. A workspace follows the same pattern: `to` is an `anthropic_beta_claude_tag_slack_workspace` address, and `id` is the `slws_` ID that List Slack Workspaces returns.